# Code review: a coordinator agent for Claude Code

The agent file under review is meant to be launched as the main thread with `claude --agent`, handing work to subagents through the Agent tool:

```yaml
---
name: coordinator
description: Coordinates work across specialized agents
tools: Agent(worker, researcher), Read, Bash
---
```

**Comment 1: the parenthesized list.** `Agent(worker, researcher)` uses the `Agent(agent_type)` syntax, so on the main thread this coordinator can spawn only the `worker` and `researcher` types. That matches the intent.

**Comment 2: the list has a condition.** It is enforced only when the file runs as the main thread via `claude --agent`. If Claude starts `coordinator` as a subagent, Claude Code ignores the list, and the agent can spawn subagents until it reaches the depth limit.

**Comment 3: the alternatives you asked about.** `tools: Agent, Read, Bash`, with no parentheses, lets the agent spawn any subagent without restriction. Leaving `Agent` out of the `tools` list means it can't use the Agent tool to spawn either built-in subagents or custom ones. If the real goal is to block a few types and allow all others, use `permissions.deny` rather than a list in `tools`.

**Comment 4: the planned `mcpServers` field.** That field works in both roles, whether the file runs as a subagent (through the Agent tool or an @-mention) or as the main session (through `--agent` or the `agent` setting). As the main session, inline definitions connect at startup together with servers from `.mcp.json` and settings files, under the same trust rule for the agent file's folder. A remote HTTP or SSE server you've used before can show `cached` in `/mcp` instead.